A Claude API request that removes a service account from a workspace can carry a version string and a list of beta values, and it may leave out either one. The string goes in the `anthropic-version` header, as in `anthropic-version: 2026-10-21`, while the list, an array of AnthropicBeta values, goes in `anthropic-beta`. Those two are the optional headers of the Delete Service Account Workspace Member endpoint, which sits among the beta organization endpoints at `DELETE /v1/organizations/workspaces/{workspace_id}/service_accounts/{service_account_id}`.